Which resource gets linked depends on the cloud that a company uses to serve Claude to end customers, its own customers whom Anthropic approved for zero data retention (ZDR). A Foundry organization is linked by request to the account team, which covers Microsoft Foundry. AWS accounts are the linked resource for Amazon Bedrock, and Google Cloud projects for Claude Models on Google Cloud (Google managed). Those last two links come with a caution, since removing them isn't something the company can do by itself.